Rafael teaches a statistics lab course and wants to walk his students through each step Claude took while analyzing a sample dataset, then let them tinker with the code themselves. In the old Claude Science desktop app, now closed, he would have opened the Notebook.

In Claude Science in Claude, the replacement is the book icon at the top of the chat. After Claude runs code, Rafael selects that icon to see each step laid out. The view has a limit that matters for his class: he can't edit or run code there. For the hands-on part, he downloads it for Jupyter, and the students work with it in Jupyter instead. The book icon covers the walkthrough, and the download covers the tinkering.